**Decision guide: matching legal work to a Claude product**

Anthropic reported in its May 15, 2026 article "Deploying Claude across the legal industry" that most legal teams using Claude ran more than one Claude product. Their work covered contract review and redlining, M&A diligence, privacy impact assessments, regulatory monitoring, litigation prep, and outside counsel oversight. The article assigns each of four products a kind of work, and a team can use those assignments as a first sort.

1. If the task is chat or research, the article points to **Chat**.
2. When the work is at the level of a whole matter and spans files and apps, it points to **Claude Cowork**.
3. For hours spent inside Word, Excel, PowerPoint, and Outlook, the match is **Claude for Microsoft 365**.
4. A team that wants to build and deploy custom legal applications is directed to **Claude Platform**.

The article introduced a deployment guide for the legal industry that takes the choice further. That guide includes a product matrix showing when to use Chat, Claude Cowork, the Claude Microsoft 365 add-ins, and Claude Platform. It covers each Claude product, the connectors and practice-area plugins purpose-built for legal work, and a three-phase adoption plan.

Customization is a separate topic in the guide. It describes the connectors, skills, subagents, and plugins that tailor Claude to the playbooks, precedent, and house style of a law firm or an in-house team.